**In Go I tried `UserListParams{Limit: 10}` for listing org users with the Anthropic SDK. What should the struct and the limit actually look like?**

Two things need changing. Parameter types for the Admin API (Claude Platform's organization-management API) in the Go SDK follow the pattern `anthropic.BetaOrganizationUserListParams`: the name spells out Beta, Organization, the resource and the operation. The `Limit` field is set through the helper `anthropic.Int(10)` instead of a bare number.

```go
params := anthropic.BetaOrganizationUserListParams{Limit: anthropic.Int(10)}
users := client.Beta.Organization.Users.ListAutoPaging(ctx, params)
```

The short name `UserListParams` is what the Java and Rust SDKs use, which may be where you saw it. In Go, use the longer `BetaOrganization...` form, on an SDK release from August 26, 2026 or later.